To end a service account's membership in a workspace through the Claude API, send a DELETE request to `/v1/organizations/service_accounts/{service_account_id}/workspaces/{workspace_id}`, filling in the two IDs. This operation is named Remove Workspace From Service Account. Although the name puts the workspace first, the effect is that the service account is removed from that workspace. Authenticate with an `org:admin` OAuth access token rather than an Admin API key, and expect the default workspace to be handled differently, since the implicit membership there cannot be deleted this way.